Someone looking for a law school clinic's end-of-semester handoff documents would find them under `~/.claude/plugins/config/claude-for-legal/legal-clinic/`, at these relative paths:

```
handoffs/[semester]/[case_id].md
handoffs/[semester]/_summary.md
```

The first pattern is the memo for one case and the second is the summary for the cohort. How they are routed afterward depends on whether the clinic's supervision model is a formal queue, configurable flags or lighter-touch. The files are written and routed by `/semester-handoff`, a skill in the legal-clinic plugin from Anthropic's anthropics/claude-for-legal repository.